Settings from the Enterprise Admin Console can be ignored by Claude Code in the terminal and in VS Code after an administrator rolls out a new Claude Code policy, for example to add a key for Claude Desktop on third-party (3P). The case arises where developers sign in to the console from Claude Code and the new policy leaves the organization unnamed. To keep the console settings in effect, the administrator names the organization in the new Claude Code managed settings before deployment.